An assistant prefill, a `budget_tokens` value and a `fallbacks` list each produce a 400 on Claude Haiku 5.5. The `fallbacks` rejection exists because Claude Haiku 5.5 has no server-side fallback. Claude Haiku 4.5 is more permissive on the Claude API: prefill and `budget_tokens` are accepted on every API version, and the sampling parameters (`temperature`, `top_p`, `top_k`) are accepted only on `2023-06-01`. This thinking setting passes on Claude Haiku 4.5 and fails on Claude Haiku 5.5:

```json
{"thinking": {"type": "enabled", "budget_tokens": 2048}}
```